A freelance copywriter wants a second opinion on a client proposal but dislikes getting back a fully rewritten version. She then has to compare it with her draft line by line to find what changed and restore the sentences she preferred.

Redlining with Claude suits her better. As part of file creation, which lets Claude create and edit files directly, Claude can redline or edit a document by leaving suggestions and comments on it, much as a coworker reviewing her draft would.

She shares the proposal and asks, "Redline this document. Leave suggestions and comments on the structure and wording." Claude returns the document with its feedback marked. She goes through the suggestions and comments, takes the feedback where she wants it, and leaves it where she doesn't.